An IT lead at a logistics company keeps a shared spreadsheet where colleagues note which outside tools they want Claude to connect to. Half the entries are stale, and nobody can tell which asks came in this week.

Her organization is on Claude Enterprise, so the Connectors API can replace the spreadsheet. Its List Connector Requests endpoint, `GET /v1/organizations/connector_requests`, returns the organization's Connector Requests with the most recently requested first. Each Connector Request gathers what members have asked for in claude.ai's connector directory for one connector. The newest demand therefore appears at the top of the response without any sorting on her side.

The Connectors API is in beta, and every call needs the header `anthropic-beta: ce-connectors-2026-09-16`. It is available to Claude Enterprise organizations only, not to Claude Platform (Claude Console) organizations or to organizations with HIPAA readiness enabled.